**I'm building a session picker with the Python Agent SDK. My plan is to treat `custom_title` as proof that a user named the session, and I assumed `summary` is always an auto-generated recap. Sound right?**

Both assumptions are off. On `SDKSessionInfo`, the session metadata object that `list_sessions()` returns, `custom_title` holds the title the user set, but when no one has set a title it holds the auto-generated one. A value there therefore doesn't show that a person chose the name. Its type is `str | None`.

`summary` is the session's display title, and an auto-generated summary is only one of the things it can contain. It may be the custom title, the most recent prompt, the auto-generated summary, or the first prompt. Because `summary` is typed `str`, it suits the label in your picker.